Before wiring anything into his app, Dmitri, a freelance developer, wants a quick terminal check that the environment ID a client sent him resolves to something real. He holds an Anthropic API key and calls the Claude API directly, with no cloud provider in between.

A single curl call to the beta Get Environment endpoint does it. He exports `ENVIRONMENT_ID` and `ANTHROPIC_API_KEY`, then runs:

```bash
curl https://api.anthropic.com/v1/environments/$ENVIRONMENT_ID \
    -H 'anthropic-version: 2026-10-21' \
    -H 'anthropic-beta: managed-agents-2026-04-01' \
    -H "Authorization: Bearer $ANTHROPIC_API_KEY"
```

The host is `api.anthropic.com`, and the key travels as a bearer token in the `Authorization` header. That header uses double quotes so the shell expands the variable. A 200 response contains the environment as JSON.